Before inviting six curators and two front-desk managers onto a museum's exhibit-planning system, a developer wants to tell each of them what will appear on screen after they log in. The system's agents run on a self-hosted Claude Managed Agents server. So far his plan is to ask every colleague to describe their view and then collect the answers in a spreadsheet.

A survey isn't needed. The guide to the server's console, titled "Use the console on your server" (https://platform.claude.com/docs/en/managed-agents/self-hosted/console), describes who sees what in that console. The same guide covers setting up sign-in, so he can read about visibility while he configures access.

A neighboring question has a different home. For who can reach the server itself, and for what leaves the museum's network, he should read "Data and access in self-hosted Claude Managed Agents."